**Briefing: the Postman plugin for Claude Code**

Postman is the name of a plugin listed in the Claude plugin marketplace, at claude.com/marketplace/plugins/postman. The plugin is for Claude Code, and its subject is the API (application programming interface). Its listing sums up the purpose in one phrase: "Full API lifecycle management for Claude Code."

*What it runs on.* The listing names one underlying component, stating that the plugin is "Powered by the Postman MCP Server."

*What it does.* According to the listing, a Claude Code user with the Postman plugin can carry out seven kinds of API work:

1. Sync collections.
2. Generate client code.
3. Discover APIs.
4. Run tests.
5. Create mocks.
6. Publish docs.
7. Audit security.

These seven tasks follow directly after the phrase about lifecycle management, and they show the range that the phrase covers. The list includes finding an API and producing code that calls it, and it also includes testing, documentation and a security check. All seven are the listing's own claims about the plugin.

*Other details on the listing.* The marketplace page for the Postman plugin has shown an install count of 20,482. It also carries a "View source" link under the label "Plugin source".